**`security_posture_page_enabled` and `security_posture_comparison_window_days`**

Both names refer to Security Center, a page in Claude organization settings. `security_posture_page_enabled` is a Boolean that reports whether the page is on. `security_posture_comparison_window_days` is an Integer setting that gives how many days of changes Security Center is set to show, either 7 or 30. The Claude Compliance API returns them from `GET /v1/compliance/organizations/{organization_id}/settings`.

```json
{"type": "integer", "name": "security_posture_comparison_window_days", "value": 30}
```